**Q: I'm new to tracing Claude. One span in my trace is called `anthropic.tool_use bash`, with a space in the middle. Did something get garbled on export?**

Nothing is garbled. That is how the Claude API and the Anthropic SDK name OpenTelemetry tool spans. A tool span's name has three parts: a fixed name, a space, and the tool name. In `anthropic.tool_use bash`, the fixed name is `anthropic.tool_use` and the tool name is `bash`.

Spans for requests follow a different rule. They take the name of the request's API method, such as `anthropic.sessions.events.send`. When you write a filter for tool spans, include the space and the tool name to match one tool, or match on the fixed name as a prefix.